**Questions and Answers: Zoom Scopes That Are Easy to Guess Wrong**

The answers come from the granular OAuth scopes reference in the Zoom plugin of Anthropic's knowledge-work-plugins repository, which lists the permission strings for each Zoom API endpoint.

*Is previewing a Zoom Commerce order a read?* It is listed under a write scope. Previewing delta order metrics and subscriptions uses `zoom_commerce:write:order:admin`, as does creating a subscription order. The read scope, `zoom_commerce:read:order:admin`, gets order details by order reference ID or all orders for a Zoom partner.

*Does updating a deal registration use an update scope?* No. Both updating and creating use `zoom_commerce:write:deal_registration:admin`. A registration's details, a partner's valid registrations and the valid Zoom Campaigns a registration can be associated with come through `zoom_commerce:read:deal_registration:admin`.

*Which resource name creates an end customer account?* The scope is `zoom_commerce:write:sub_account:admin`. The other account scopes say `account`: `zoom_commerce:update:account:admin` adds contacts to an existing end customer or one's own account, and `zoom_commerce:read:account:admin` lists the accounts associated with a Zoom Partner/Sub-Reseller by account type or gets details for a partner, subreseller or end customer.

*Is moving a Zoom Calendar event an update?* Moving an event between calendars uses `calendar:write:move_event`. Quick add uses `calendar:write:quick_add_event`, import uses `calendar:write:import_event`, and listing a recurring event's instances uses `calendar:read:instance_event`. All four have an `:admin` variant.

*Are Zoom Clips scope names singular or plural?* They vary. Getting a clip's collaborators is the singular `clips:read:list_collaborator`, while removing a collaborator is the plural `clips:delete:collaborators`. Comments run the other way, with `clips:read:list_comments` for listing and `clips:delete:comment` for deleting. Each of these is also listed with `:admin`.